**Q: I saw a flyer for something called Claude Campus Ambassadors. I assume it's actually Anthropic's own program and not some third party borrowing the Claude name?**

That's right. Claude Campus Ambassadors is run by Anthropic, the company that makes Claude. An external agency provides programmatic support, but the program itself belongs to Anthropic. Its purpose is to let students lead student-driven AI initiatives on their own campuses with Anthropic's support. What a student leads depends on their stage of study: undergraduates run a Claude Builder Club, STEM or humanities master's students run Claude Campus Conversations, and PhD students or postdoctoral researchers run Claude Science workshops.